**New developer question: what does "perceived response time" mean for a Claude support chatbot, and how do I lower it?**

It refers to how long the wait seems to the customer. Streaming is the technique for reducing it. Without streaming, a user waits until Claude has generated the entire response. With streaming, the answer reaches them progressively, so they see it while it is being generated.

The technique applies when responses are potentially lengthy, such as a detailed explanation of insurance coverage. In that situation, streaming can improve user engagement and satisfaction. You implement it with the Anthropic Streaming API plus a front end that shows chunks of text as they come in.